**Before and after: rewriting a Claude prompt that asks for UI element boxes**

A team building a UI testing tool on the Claude API sends screenshots and wants the location of each button. Claude supports this kind of task: it can locate and label regions such as UI components, tables, form fields and chart elements, and return boxes or points for them.

**Before**

> Find the buttons. Return bounding box coordinates between `0` and `1000`.

This asks for normalized coordinates, meaning values on a fixed scale independent of image size, and Claude does not work well with them. It also never says which corners the numbers describe.

**After**

> Return the bounding box of each button as `[x1, y1, x2, y2]` (top-left and bottom-right corners) in pixel coordinates.

Absolute pixel coordinates are what Claude works best with, and accuracy is best when the prompt states the expected format.

**Making the reply parseable.** To receive JSON in place of prose, the team defines a schema with structured outputs, giving each detected element an object that contains its four-number array. One element might come back as:

```json
{"label": "Save", "box": [612, 40, 700, 72]}
```

**Interpreting the numbers.** They are measured from the top-left origin `(0, 0)`, x to the right and y downward, in the image Claude processes after resizing it to fit the model's native resolution. To click the real button, the tool either uploads a screenshot already resized to that size or rescales the reply.

**Getting the 0-to-1000 scale anyway.** Application code handles it: divide by the resized width and height, then multiply by 1000. Claude pads images to multiples of 28 px, and the padded dimensions must not be the divisor, because they scale every coordinate slightly.